Sunset Boulevard is one of the themes in the theme-factory skill, which lives in Anthropic's anthropics/skills repository on GitHub. Skills are folders of instructions, scripts and resources that Claude loads dynamically for specialized tasks. The theme is defined in `skills/theme-factory/themes/sunset-boulevard.md`, which describes it as "a warm and vibrant theme inspired by golden hour sunsets, perfect for energetic and creative presentations."